Session, agent, and environment IDs accompany every model call that a self-hosted Claude Managed Agents server makes to the Claude API in releases after 0.15.0. A configuration carried over from 0.15.0 or earlier can still hold an attribution setting, and a newer server won't start while it is present. Look for `inference.attribution` or `CMA_INFERENCE__ATTRIBUTION` and remove whichever you find.